**Hybrid retrieval and its ordering problem**

Hybrid retrieval combines vector search with BM25 search and merges what the two indexes return. The approach works well, but it has rough edges: when a query contains specific terms or abbreviations, the results may not come back perfectly ordered. The Claude Academy course "Claude with Amazon Bedrock" addresses this weakness with LLM-based re-ranking, in which Claude receives the merged results and reorders them by relevance to the user's question.